**Where the meeting credential comes from in an Unreal Zoom build**

A short-lived token or signature, handed over by a backend, is what an Unreal project uses to authenticate on its way into a Zoom meeting. That step sits between two others: it happens once the wrapper SDK context has been initialized, and before the join or start is triggered through the wrapper API (the wrapper being Unreal's interface to the Meeting SDK). The Zoom plugin for Claude, a partner-built plugin in the anthropics/knowledge-work-plugins repository, gives this guidance in its Unreal Join/Start Pattern under the Meeting SDK skill.